**Three plots for choosing a model configuration**

Pass rate against output tokens, pass rate against cost, and pass rate against latency are the three comparison plots that an attendee gets from the tau2-bench sweep in Anthropic's "Picking the Right Model" workshop. Tasks in tau2-bench, Sierra's benchmark for agentic tool use, are scored pass/fail. The plotted data comes from a full grid of model x thinking x effort that is run over multiple trials. Building the grid, running it and producing the plots is the work of the Claude Code skill `eval-audit-and-sweep`.